**Q: My coworker swears there's a special outcomes-only beta flag on top of the Managed Agents one. Before I go hunting for it, is that true?**

You can skip the hunt. Outcomes in Claude Managed Agents list one required beta header, `managed-agents-2026-04-01`. Outcomes are the beta feature in which an agent keeps revising its work until a grader finds that it meets your rubric of criteria.

The same value comes up again when you collect the agent's output files. Filtering the Files API list by `scope_id` (set to the session ID) needs that header on the list request, so the Python SDK call goes through the `beta` namespace and passes it explicitly:

```python
files = client.beta.files.list(scope_id=session.id, betas=["managed-agents-2026-04-01"])
for file in files:
    print(file.id, file.filename)
```